Darnell, an IT administrator, has drafted a few sentences describing his job and how he likes reports laid out. He wants Claude Cowork to start every session knowing them, but he can't work out where the text goes, and he sees two similar-looking fields.

The text is a set of global instructions, the standing brief that Claude references in every Cowork session. The setup takes these steps:

1. Open Settings in Claude and search for "instructions".
2. Select **Instructions for Claude**.
3. Write the brief and save.

There is one exception, and it answers Darnell's confusion. If a separate field named **Global instructions** is also listed, that field is the one to use for Cowork tasks. Since he sees both, he pastes his sentences into **Global instructions** and saves. Someone who sees only **Instructions for Claude** writes the brief there.